Priya runs a plant genetics lab at a university and has paid for a standard Claude Team subscription for months. A colleague mentions that academic labs can get much cheaper seats, and Priya wonders whether she must abandon her current workspace and rebuild it from scratch.

She doesn't have to. The Claude Team plan for scientists gives academic and non-profit research groups discounted Team pricing, with Standard seats at $0 and Premium seats at $15 per user per month, and that pricing can be applied to a Team plan that already exists. Two conditions hold. The plan must be one that she manages, and she must first be verified as eligible for the discounted plan. Verification comes through the application flow at claude.ai/labs-verification/attestation. Until that verification is complete, the discounted pricing cannot be applied to her existing workspace.